**Removing a memory from a store on Amazon Bedrock**

Getting rid of one memory in a memory store calls for a DELETE request to that memory's path, filled in with the ID of the store and the ID of the memory:

```
DELETE /anthropic/v1/memory_stores/{memory_store_id}/memories/{memory_id}
```

Retrieval (GET) and update (POST) use this path as well. The DELETE form appears in the Claude platform docs as Delete a Memory, an operation of the Memories (Amazon Bedrock) beta API.